**Screen-share script: applying for EFS from Claude Platform on AWS**

*For a trainer guiding an admin through the application for Enterprise Frontier Safeguards (EFS), which is in beta. The portal steps are the same on Claude Models on Google Cloud (Anthropic managed).*

"Before we click anything, open your notes. You should have IDs for your company's other Claude organizations, AWS accounts and Azure subscriptions that use Claude, and project numbers for any Google Cloud projects. Product should have told you whether people outside the company use something you built on Claude and whether they can prompt the model, and given you a link with a short description. You also need a security contact who is reachable 24/7. Applicants on Claude Platform have the added rule that the contact is on their email domain."

"Stay in the Claude Console, because on this platform it's the only way to sign in to the Verification Portal. Go to the Grants or Programs page at https://platform.claude.com/settings/grants and click **Open Verification Portal**."

"Sign in and find the **Enterprise Frontier Safeguards** card. Click **Apply**, then **Start application**. If you see a button like **Set up organizations** or **Accept terms** where the application should be, stop, since your company is eligible already and goes to Finish setup."

"Now submit and read the page to me. **In review** is what we want. A message that your organization isn't eligible yet would mean the portal didn't send the application, and there'd be no decision to wait for."

"Come back to this page regularly. It tells you when to expect a decision and lists anything to answer or try again. Anthropic sends the result by email, but on AWS it might not reach you. If you intend to accept the EFS terms, start on the program requirements now, because meeting them can take time."